**Q: My understanding is that the file I link against for the Zoom Video SDK on Windows is sdk.lib, and that it lives in the SDK's lib folder. Have I got that right?**

Yes. The Zoom plugin's build errors guide, in the anthropics/knowledge-work-plugins repository on GitHub, lays out a Zoom Video SDK for Windows project with `sdk.lib` inside `SDK/lib/`, and it tells you to link that library. Two Visual Studio linker settings do this. Under Linker → General → Additional Library Directories, add the folder:

```
$(SolutionDir)SDK\lib
```

Under Linker → Input → Additional Dependencies, add the file:

```
sdk.lib
```

An unlinked SDK library is the cause that the guide gives for `error LNK2019: unresolved external symbol "CreateZoomVideoSDKObj"`.